Lena consults for a medical clinic in the mornings and works for her own design studio in the afternoons. She belongs to both organizations in Claude Desktop. The clinic is on Claude Enterprise with the HIPAA configuration, an organization setting that restricts features in products such as Cowork. After lunch she switches to the studio's organization, yet some restrictions from the morning are still in place, and switching back and forth changes nothing.

This is how Claude Desktop behaves: after it has run under the HIPAA configuration, it keeps some restrictions until it restarts, whichever organization the member switches to. Changing the selected organization isn't enough to lift them.

The fix is to restart Claude Desktop. Lena quits the app and opens it again after switching to her studio's organization.